**Our org uses a customer-managed encryption key. Just reading a Claude Tag Bundle's plugin list gives us a 403 with no error code. Surely reads should be fine?**

Reads aren't exempt. When an organization uses a customer-managed encryption key (CMEK), any Claude Tag API request for these parts of a Claude Tag Bundle can return `403`, whether it reads or changes them:

- repositories
- plugins
- credentials
- domain entries

So a codeless `403` on your plugin list is consistent with your CMEK setup. Ask your Anthropic account team which restrictions on Bundle changes apply to your organization. This holds for the Claude Tag API beta, which is available only to Claude Enterprise organizations.